**Grading rubric: scoring generated pages against Anthropic's frontend aesthetics prompt**

A team that adds Anthropic's sample `<frontend_aesthetics>` snippet to the system prompt of a Claude API application can grade the resulting pages on the snippet's own criteria. The snippet is a set of design instructions meant to steer Claude away from generic front ends.

| Criterion | Meets the snippet | Falls short |
| --- | --- | --- |
| Typography | Beautiful, unique, interesting fonts | Inter, Roboto, Arial or system fonts |
| Palette | Dominant colors with sharp accents | Timid, evenly distributed colors, or a cliché such as a purple gradient on white |
| Theme | One cohesive aesthetic, held consistent by CSS variables | No commitment to a single aesthetic |
| Background | Layered CSS gradients, geometric patterns or contextual effects that match the aesthetic | A default solid color |
| Structure | Choices with character specific to the context | Predictable layouts and component patterns, cookie-cutter design |
| Motion | One well-orchestrated page load with staggered reveals using `animation-delay` | Scattered micro-interactions with no high-impact moment |

Two notes help graders apply the table consistently.

First, the animation technique depends on the target. For HTML the snippet gives priority to CSS-only solutions. For React it calls for the Motion library when that library is available, so a React project lacking it shouldn't lose credit for doing without.

Second, a palette borrowed from a code editor's theme or from a cultural aesthetic is in line with the instructions, since the snippet names IDE themes and cultural aesthetics as sources of inspiration.